**Why does the Zoom plugin for Claude have a page about version drift for React Native?**

The Zoom plugin is a partner-built Claude plugin in Anthropic's knowledge-work-plugins GitHub repository, made for planning, building, and debugging Zoom integrations. Its troubleshooting material for the Zoom Meeting SDK React Native wrapper includes version drift guidance, and the reason it gives is that the wrapper and the native SDKs evolve. Version drift here means the differences that appear between one version and the next. The guidance lists things to reconfirm or re-test after an upgrade and adds a five-step upgrade checklist. It sits at `partner-built/zoom-plugin/skills/meeting-sdk/react-native/troubleshooting/version-drift.md` in the repository.